Going from one mounted file to three in Claude Managed Agents (beta) calls for no new method, only a longer list. Up to 500 files are supported per session, and each one is declared the same way as the first. In Python:

```python
resources = [
    {"type": "file", "file_id": "file_abc123", "mount_path": "/data.csv"},
    {"type": "file", "file_id": "file_def456", "mount_path": "/config.json"},
    {"type": "file", "file_id": "file_ghi789", "mount_path": "/src/main.py"},
]
```

This list is the `resources` array (`Resources` in C# and Go) that you pass when creating the session.